# Console Lab: Answer One Custom Tool Call by Hand (Claude Managed Agents, Python)

This lab uses a Python shell, an `anthropic.Anthropic()` client named `client`, and a `session` whose agent has just called a custom tool, which is a tool that the client executes.

**Step 1: find the call.** Poll the session. The events are in `.data` on the returned object.

```python
events = client.beta.sessions.events.list(session_id=session.id)
for event in events.data:
    print(f"{event.type}: {event.id}")
```

Look for the line that begins with `agent.custom_tool_use` and note its ID. Assume it is `sevt_abc123`, and that the event's `evaluated_permission` is `"ask"`, so a decision is needed.

**Step 2a: refuse.** Send a lone confirmation. Leave the tool unrun and send no `user.custom_tool_result`.

```python
client.beta.sessions.events.send(
    session_id=session.id,
    events=[{"type": "user.tool_confirmation",
             "tool_use_id": "sevt_abc123", "result": "deny"}],
)
```

**Step 2b: or approve.** Send the same event with `"result": "allow"`, run the tool, and report its output. Text goes inside a content block, the block goes in the `content` list, and the whole event goes in `events`:

```python
client.beta.sessions.events.send(
    session_id=session.id,
    events=[{
        "type": "user.custom_tool_result",
        "custom_tool_use_id": "sevt_abc123",
        "content": [{"type": "text", "text": "All 42 tests passed."}],
    }],
)
```

**Compare the payloads.** The ID from step 1 appears in both, under different keys. The confirmation is made of `type`, `tool_use_id` and `result`. The result event is made of `type`, `custom_tool_use_id` and `content`.